A support engineer inherits a desktop meeting app built on Electron and has a ticket queue full of vague complaints: one user cannot get into a call, another sees the app fail to load a component, and a third reports choppy captured video. She wants a way to sort them before digging in.

The Zoom plugin, a Claude plugin in the partner-built folder of the anthropics/knowledge-work-plugins repository, has a Meeting SDK Electron troubleshooting page titled "Common Issues" that groups problems into four categories. They are an SDK that initializes while join fails, native addon load failures, callback silence or partial feature behavior, and raw data instability. Each category comes with three checks or fixes, so she can assign every ticket to a category and start from its list. The page lives at `partner-built/zoom-plugin/skills/meeting-sdk/electron/troubleshooting/common-issues.md`.